**`external_storage.recovered` and `external_storage.failed`: delay after the check**

`external_storage.recovered` usually reaches a Claude API organization webhook endpoint (beta) within minutes of the next daily check that a customer-owned storage bucket passes. `external_storage.failed` usually follows a failing check by about 15 minutes. Both delays are counted from the check and not from the change in the bucket. Anthropic runs that check once a day, so either event can trail the real change by a day or more.